**Q: What do interactive connectors look like in Claude, and can I keep talking to Claude while one is open?**

Interactive connectors, which show live apps inside a Claude conversation instead of only returning text, appear in two ways. Inline cards are compact components embedded in the conversation, and they show summaries, confirmations or quick actions. Fullscreen view is an immersive interface for complex interactions such as data visualizations or document editing. Going fullscreen doesn't cut you off from the chat: the conversation composer, where you type your messages, remains available, so you can continue chatting with Claude while you work in the larger view.